`incidents` is one of the capabilities in the `STACK.md` template of Anthropic's On-Call Kit (anthropics/oncall-kit), and its binding records where incident records live. The default is threads in the on-call channel. Per-incident channels, pager incidents and tickets are the alternatives. The row's Notes column records how a human opens an incident, and the template's example is a "🔴 INC:" thread. Its sample probe result is `{{✅ can read + post to records}}`.